**We're building a Claude Code plugin that our whole team will share. I assume the fuller layout, with commands, agents, skills and hooks together, is the intended fit?**

It is. The plugin-structure skill in Anthropic's plugin-dev plugin calls that layout the standard plugin pattern and names team collaboration tools as one of the cases for it. The skill gives three other situations where the pattern applies: production plugins meant for distribution, plugins that require consistency enforcement, and complex workflows with multiple entry points. Its worked example of the pattern is a plugin called `code-quality`, which combines commands, agents, skills and hooks in one directory.